Sunniva, a quality tester at a game studio, suspects that a bug crept into a team add-on between two releases. To compare them file by file, she needs faithful copies of what was saved for each release.

The beta organization Plugins API on the Claude platform provides Download Plugin Version Archive for this:

```
GET /v1/organizations/plugins/{plugin_id}/versions/{version}/content
```

It downloads one Plugin version's `.zip` archive, exactly as stored. Because each request returns a single version's archive, Sunniva calls it twice with the same `{plugin_id}` and a different `{version}` each time. She then unpacks both archives and compares their contents, knowing that each matches the stored copy.

One detail applies if the Plugin comes from a colleague's own collection: downloads of Plugins from members' personal plugin marketplaces can be recorded on the Compliance API activity feed. A download of that kind may therefore leave an entry in the feed.